**I keep a little status block (open files, to-do list) at the end of the transcript and refresh it each turn. Why does Claude Haiku 5.5 lose its earlier thinking?**

Refreshing that block rewrites something you already sent. On the Claude API, Haiku 5.5 uses preserved thinking: a `thinking` block's `signature` records every message before it, including the status block as it looked then. When you re-render or replace that block, the thinking that followed it no longer matches, so the request fails or the reasoning is dropped under `drop_block`. This pattern is called tail state re-rendered every turn, a Tier 2 (fixable) cause. Append each updated status as a new turn and leave the old ones untouched.